"Terminated" is the status a study receives on ClinicalTrials.gov, together with the reason, when it ends early. The institutional review board (IRB) hears immediately and is given the reason, every enrolled participant gets a letter, and every site is informed. For studies under an Investigational New Drug application or Investigational Device Exemption (IND/IDE), FDA is notified within the required regulatory timeframe. These notification steps are specified in Section 10.2 of Anthropic's clinical-trial-protocol skill, in the anthropics/life-sciences repository.